**Stopping or continuing when the sandbox cannot start (TypeScript Agent SDK)**

A TypeScript Agent SDK session that requests the sandbox with `enabled: true` halts at startup by default if the sandbox does not pass its startup check. You can choose the opposite behavior: the session continues, commands execute with no sandbox, and stderr carries a warning. One field of `SandboxSettings`, passed in the `sandbox` option of `query()`, controls the choice. It is `failIfUnavailable`, which is `true` unless you change it:

```typescript
sandbox: {
  enabled: true,
  failIfUnavailable: false // fall back to unsandboxed execution
}
```